Code that displays the history of a Claude Managed Agents memory store (public beta) should not count on every memory version, the immutable snapshot recorded per change, having a file path. A version may still say who acted and when while its `path`, `content`, `content_sha256` and `content_size_bytes` have been cleared. That combination is the result of redaction, performed in the Python SDK with `client.beta.memory_stores.memory_versions.redact`. Those four fields are the only ones it wipes, so the rest of the audit record survives.